The Rate Limits API is the programmatic route to an organization's Claude API limits. It serves two purposes: reading limits in code and setting workspace limits in code. For simply looking at the current limits, the Claude Console has a Rate limits page at `platform.claude.com/spending/rate-limits`, which shows them along with the organization's usage tier.